An Agent SDK wrapper around Claude Code may need to gather input about a pending tool call and continue afterward. When Claude Code runs in non-interactive mode with `-p`, a hook can end the turn while keeping that tool call intact, so the wrapper can resume once it has the input. The `PreToolUse` hook exits 0 and sets `permissionDecision` to `"defer"`:

```json
{
  "hookSpecificOutput": {
    "hookEventName": "PreToolUse",
    "permissionDecision": "defer"
  }
}
```